The self-hosted Agent Proxy for Claude Code keeps running with no request hook if, at start, the hooks folder is absent or holds no file named `request`. Getting the hook into effect takes installing it, reading it, and restarting the proxy afterward. The proxy reports this condition at startup with the line `agent_proxy_hook_missing`, so look for it if you expected a hook to be active.